**Q: I want Claude to watch our alerts channel in Slack and post updates on a schedule. How do I keep those posts from turning into walls of text?**

Specify the output format when you set it up. A Claude Tag monitor or digest that posts on a schedule lands in the channel again and again, so spell out the shape of each post. Say how long each item should be, give Claude the status legend to use, and tell it what to leave out:

```text
@Claude every 6 hours, check #alerts and post one line per item: 🔴 needs a person, 🟡 watch, 🟢 fine. Skip 🟢 unless something changed.
```

With length, legend and omissions stated, the channel can read every post at a glance.